# Design note: ultrareview when there is no base to compare against

A branch review in Claude Code's ultrareview (`/code-review ultra`, research preview) examines the diff between your branch and a base. Three repository states lack a usable comparison, and each is handled differently.

| State | Behavior | Where it launches |
| - | - | - |
| First commit of a repository (Claude Code v2.1.277 or later) | Reviews every file in the commit | Only after confirmation in the launch dialog |
| No merge base | Reviews every tracked file | After dialog confirmation, or when you run `claude ultrareview` yourself |
| No branches or other refs | Refuses | Nowhere |

**First commit.** Nothing earlier exists for comparison. Because dialog confirmation is mandatory, the `claude ultrareview` subcommand and `claude -p` both refuse and send you to an interactive session. If untracked files are present, ultrareview refuses and tells you to `git add` those you want included.

**No merge base.** This covers a branch with no history in common with the base branch and a repository with no base branch at all. The fallback requires a full clone. In `claude -p`, and anywhere else that has neither the confirmation nor the subcommand, ultrareview refuses, explains that every file would be reviewed, and points to an interactive session.

**No refs.** An example is a detached HEAD produced by fetching a URL and checking out `FETCH_HEAD`. Claude Code declines and suggests creating a branch first.

**Size limits still apply.** Both whole-file fallbacks are held to the same limits as any branch review, by default 500 changed files and 8,000 changed lines, checked before review work begins. The numbers can change. A refusal lists the current limits, the diff size, and the most heavily changed files, while an oversized pull request gets file and line counts only.